A game studio's IT lead, Tomasz, wants Claude to review pull requests in all of the studio's repositories with one setting, and he is checking what to arrange first. Covering a whole GitHub organization with Claude's Code Review has three requirements, and all of them must be met. The GitHub account Tomasz connected to Claude has to be an owner of that GitHub organization. The organization has to be on github.com, and personal GitHub accounts aren't eligible. A monthly spend limit must also be set, either for his Claude organization or for Code Review. With those in place, an Owner or Claude Ship admin sets **Review runs** on the organization's row in the **Repositories** table under **Organization settings > Claude Ship** on claude.ai. Coverage this wide can raise spend significantly.